# Decision Guide: Turning Off a Claude Code Plugin

The way to disable a Claude Code plugin depends on where it came from. Every plugin has an id shaped `<name>@<origin>`, and the text after `@` identifies where Claude Code found it. Ids appear in settings files and in the output of this command:

```
claude plugin list --json
```

Match the ending to a case below.

**It ends in the name of a marketplace.** You installed the plugin from a marketplace (a plugin catalog) that you added, and `<name>` is its entry name in `marketplace.json`. Under `enabledPlugins` in a settings file, set `"<name>@<marketplace>": false`. The value `true` turns it on.

**It ends in `@inline`.** The plugin came from `--plugin-dir`, `--plugin-url`, the `CLAUDE_CODE_PLUGIN_DIRS` variable, or the `plugins` option passed by an Agent SDK app. It lasts for that session only. It is on unless its manifest has `defaultEnabled: false` or a settings file has `"<name>@inline": false`.

**It ends in `@synced`.** You or your organization turned the plugin on for your claude.ai account, and Claude Code downloaded it. A settings file can disable it with `"<name>@synced": false`, and `defaultEnabled: false` in the manifest also keeps it off where that applies. One exception matters: when your organization has marked the plugin as required, disabling it yourself does nothing.

**It ends in `@builtin`.** The plugin ships inside Claude Code, and you switch it on or off in `/plugin`. Certain built-in plugins, including the built-in guard, cannot be turned off.

**It ends in `@skills-dir`.** The plugin sits in a skills directory, and `"<name>@skills-dir": false` in a settings file overrides its manifest.